**Q: Just shipped a change to our Claude API integration that touches cached content. How do I tell if I hurt prompt caching, and how do I find the culprit?**

Start by checking your cache reads. After any cache-invalidating change, such as a new tool definition or an edited system prompt, confirm that reads have not dropped.

If they have, turn to cache diagnostics, which shows where the prefix diverged. That location is the useful clue, because the Claude prompt cache is a byte-exact prefix match running through tools, then system prompt, then messages, and everything after the first difference is invalidated. One thing to look for is per-request text such as a timestamp placed ahead of the stable prefix, which makes every request a full cache write.